**When a proxy keeps Claude Desktop from getting a response**

An unreachable proxy, a proxy demanding a sign-in that the app cannot perform, and a proxy that disallows the host all tend to look the same in Claude Desktop on 3P (third-party inference): no response comes back from a host. Two checks narrow it down. The device's OS proxy settings (or the pinned key from managed configuration) should lead to a reachable HTTP proxy, and that proxy should permit the inference host. The app reports the condition with a "Can't reach" banner, which names the host and offers **Copy report for IT**.